A recruiting coordinator hands Claude a task that touches several systems and expects to watch her cursor move across the screen. She wants to know when that will happen and when it won't.

Claude Cowork follows a fixed order of preference. Claude reaches for her plugins and integrations first. When those don't cover the job, it falls back to the browser. It uses the screen directly, through a feature called computer use, only as a last resort.

Anthropic's reason is that a direct integration is faster and more precise than navigating through the screen. If the systems she needs are connected through plugins or integrations, Claude tries those before anything else. Computer use is in research preview, and Claude is designed to ask permission before accessing each application on screen.